**Checking for gaps before turning on review rules**

A security reviewer at a logistics company is asked a simple question by his director: once the new approval rules go live, can any code reach production without a person looking at it? He wants to answer yes or no.

With Claude Approvals, the answer depends on two sets of settings. A pull request can merge without human review if the **Claude Approvals** check is optional in GitHub, or if the policy (the file in the repository that says who must approve) is in observe mode. Requiring the check and enforcing the policy closes those two routes, but others can remain, such as `seats: 0`, a `from` list that admits bots, or files that no rule covers.

Anyone who administers the repository or reviews its security should therefore check how the policy and the GitHub settings work together before enforcing the policy.